**Q: If Claude drafts an entry with the journal-entry skill from Anthropic's finance plugin, I can post it straight to the ledger without another review, right?**

No. The journal-entry skill in the finance plugin (repository anthropics/knowledge-work-plugins) carries an explicit notice: "This command assists with journal entry workflows but does not provide financial advice. All entries should be reviewed by qualified financial professionals before posting." The word "all" covers every entry type the skill handles, from an accounts payable accrual to a revenue recognition entry. The skill has Claude run a review checklist of its own, but the notice still calls for a qualified financial professional to review the entry before it is posted.